Tomasz came to a health startup from online retail. His first ticket asks him to exchange records with a partner clinic "in R4," and his workaround so far has been pasting long passages of the specification into Claude Code at the start of each session.

"R4" refers to HL7 FHIR R4, a standard for healthcare data exchange, and the FHIR Developer agent skill gives Claude Code specialized knowledge of exactly that standard. The knowledge spans resource structures, required versus optional fields, coding systems (LOINC, SNOMED CT, RxNorm), RESTful API patterns and validation implementation patterns. To get it, Tomasz runs `/plugin marketplace add anthropics/healthcare` in Claude Code and then `/plugin install fhir-developer@healthcare`. He can then ask Claude Code for help with the clinic integration with that FHIR R4 knowledge available to it.